In-app surveys are a Claude Enterprise feature for collecting members' feedback, and admins control how each one is set up. Admins can customize or remove questions, and they choose who receives a survey, when it runs, and where it appears. Members see the survey as a short card after a reply in the tool they're already working in. Anthropic described the feature on October 28, 2026.